A woman who records oral histories for a local heritage society has an audio interview with a retired harbour pilot, and she wants the spoken words written out so that she can quote them, with times attached so that she can find each passage again. The recording sits in her MegaScenes library.

Transcription & Subtitles, a plugin listed in the Claude marketplace, fits this job. According to its listing, it takes an audio or video file from the user's MegaScenes library and turns the speech in it into text and into SRT subtitles with timestamps. SRT is a subtitle file format in which each line of text is paired with the time it should appear. The plugin accepts audio as well as video, so her sound-only interview qualifies, and she gets both a readable transcript and timestamped subtitles from the same file.